A budget analyst supports six departments, each set up as its own organization in one Claude for Government tenant. Every month she asks each department for its Claude spending and pastes the replies into a spreadsheet. She wants one script to pull all the numbers.

A tenant usage key does this. It is a key, currently in beta, that a tenant administrator creates in the tenant admin portal. With it, a script calls the Analytics API and reads usage and estimated cost across the tenant's organizations, either as one total or split by organization.

The results have limits she should plan around. Members' names, email addresses, and IDs are never returned, so her spreadsheet can't gain a per-person column from this key. Conversation content, files, and anything users type into Claude aren't returned either.